**Decision guide: ideas, drafts or results in Content Studio**

An author working with LinkedIn posts in Content Studio, the TechWolf plugin on the Claude plugin marketplace, has four skills to choose among. The questions below follow the skills' own descriptions.

**Do you have outside material and need topics?** Choose `brainstorm-linkedin`. It produces LinkedIn post ideas from files, URLs and research, and it applies when the user supplies material such as PDFs, URLs or articles. Its description carries a warning: it is "NOT for writing or developing drafts".

**Are you ready to produce or revise the post itself?** Choose `write-linkedin-post`. According to its description, this skill should always be used for LinkedIn content, whether the job is writing, drafting, turning an idea into a draft, or editing.

**Do you want opinion topics drawn from what was posted lately?** Choose `brainstorm-opinion`. Its input is recent LinkedIn posts, meaning those from the last 30 days, and its output is ideas for opinion pieces. It fits requests to find opinion topics, brainstorm article ideas, or cross-pollinate content between LinkedIn and opinion pieces.

**Do you want to know what has worked?** Choose `analyze-performance`. It examines engagement patterns across published posts, and it is meant for reviewing performance, finding successful patterns, or optimizing future content.

The two brainstorming skills run in opposite directions with respect to LinkedIn: `brainstorm-linkedin` ends with LinkedIn ideas, and `brainstorm-opinion` starts from LinkedIn posts.